At a university research lab, sysadmin Omar ships a mandatory check inside a Claude Code plugin. Students keep tweaking it in their home folders, and he has been overwriting their changes by hand every week.

The check is a hook in a force-enabled plugin, which developers can edit when Claude Code runs it from the copy in `~/.claude/plugins`. One remedy is to take the hook out of the plugin and move it into the managed settings where `allowManagedHooksOnly` is set. It then becomes as hard to edit as those settings. The protection has a limit: a developer with admin rights on the machine can still change managed settings.

Omar's hook runs a script, which needs its own protection. He places the script on each machine in a directory that only an administrator can write to, and confirms that the same holds for every parent directory.